**Session budgets and data handling**

Session budgets, the per-session dollar caps in Claude Managed Agents (beta), are not eligible for HIPAA, a status shared by all Managed Agents sub-features. They are also not eligible for zero data retention (ZDR), with one exception: self-hosted Managed Agents under Legacy ZDR. Sessions are stateful resources, and their transcripts persist until you delete them. These data handling terms apply to the endpoints `/v1/agents`, `/v1/sessions` and `/v1/environments`.